**Blocking usage instead of running unmetered**

Fatima owns the engineering tools budget at an agency and relies on spending caps in the Claude apps gateway. She asks her administrator what happens to those caps when the gateway's database is unavailable.

During a Postgres outage, spend-limit enforcement fails open by default. Inference keeps flowing for signed-in developers, and it is unmetered until Postgres recovers. Fatima would rather pause work than accept usage that no cap checks.

The administrator makes the gateway fail closed by setting `enforcement.fail_closed_on_error: true` in its configuration. With that setting, the gateway refuses signed-in developers' inference with the `429` `spend limit unavailable` message until Postgres recovers. The refusal applies even while replicas still pass their readiness check, so a readiness grace period does not keep developers working in this mode. Fatima warns the teams what that message means.